**Operations memo: what to log from a streamed Claude response**

For the team monitoring our streaming calls to the Claude Messages API, here is where three signals live in the event stream.

**Why the message ended.** Record `stop_reason` from `message_delta`, the event that precedes `message_stop`. A logger that reads it from `message_start` stores `null`, because the value is not set at that point.

| Example stream | `message_start` | `message_delta` |
|---|---|---|
| `claude-opus-5` calls a `get_weather` tool | `null` | `tool_use` |
| `claude-opus-5-6` thinks, then answers in text | `null` | `end_turn` |

The value also gates execution: run tool calls only when it is `tool_use`.

**How many tokens were used.** Capture `usage` from both ends of the stream. In the `get_weather` example, the opening event reported `input_tokens` of 472 and `output_tokens` of 2. The closing `message_delta` reported `output_tokens` of 89. A dashboard fed only by `message_start` would show 2 output tokens for that response, and one fed only by that `message_delta` would have no input figure.

**Whether silence means trouble.** Requests that set `thinking={"type": "adaptive", "display": "summarized"}` ask for a summary of Claude's reasoning. On Claude Opus 5.6 and Claude Sonnet 5.6, that summary is sent after the reasoning has ended, so a pause ahead of it is expected. Any `thinking_delta` events in that interval have an empty `thinking` string. An alert based on time to first visible text should allow for this on those two models.